**What `WithOptions` shares and what it leaves alone**

`WithOptions` applies a changed configuration temporarily in the Anthropic C# SDK for the Claude API. It is available on every client and every service. The connection pool and thread pool are reused, and the client or service it was called on keeps its own configuration unchanged.

```csharp
var message = await client
    .WithOptions(options => options with { Timeout = TimeSpan.FromSeconds(42) })
    .Messages.Create(parameters);
```

Here `client` is an `AnthropicClient` and `parameters` is a `MessageCreateParams`; the timeout on `client` itself is not modified.